Running an untrusted Terraform configuration or module puts Anthropic credentials at risk, because credentials in the environment and in `~/.config/anthropic` are readable by three kinds of Terraform components: provisioners, `external` data sources, and other providers. This warning comes from the security guidance of the Anthropic Terraform provider, which tells users to limit themselves to configurations and modules that they trust.